A Security posture attestation in claude.ai, a person's recorded statement about how the organization stands on a recommended control, is time-limited by default. On saving, it receives an end date 90 days after the save. The one way for it to have no end date is for the person saving it to choose to save it without one.